Students of a music-theory app should get search results from two trusted teaching sites only, yet they may also paste almost any link for the tutor agent to read, apart from one ad network.

Claude Managed Agents covers both needs because `web_search` and `web_fetch` each carry their own list. `allowed_domains` makes the listed hosts the only ones a tool can reach; `blocked_domains` names hosts it can never reach. A single entry cannot hold both, but the two tools can differ:

```json
{
  "type": "agent_toolset_20260401",
  "default_config": { "permission_policy": { "type": "auto" } },
  "configs": [
    { "type": "web_search", "name": "web_search", "enabled": true,
      "allowed_domains": ["theory.example.com", "example.org"] },
    { "type": "web_fetch", "name": "web_fetch", "enabled": true,
      "blocked_domains": ["ads.example.com"] }
  ]
}
```

Under `limited` networking, the environment's `allowed_hosts` still applies to both tools.